An MCP (Model Context Protocol) server that requires credentials is set up in two places in Claude Managed Agents. The agent's `mcp_servers` entry gives the type, name and URL with no auth, while the credentials for that URL are kept in a vault, a credential store. A TypeScript caller joins them at session creation by listing the vault's ID in `vault_ids`.

```typescript
// agent declares the server; vault holds credentials for its URL
const session = await client.beta.sessions.create({
  agent: agent.id,
  environment_id: environment.id,
  async_tools: { type: "enabled" },
  vault_ids: [vault.id],
});
```